Team leads at a solar installer keep editing Claude's Slack settings, then complain that their edits vanish whenever the infrastructure pipeline runs.

This is how the Anthropic Terraform provider treats Claude Tag (beta, Claude Enterprise organizations only). The next apply reverts changes made in claude.ai or Slack to `enabled`, `instructions`, `model`, `environment_id`, and `guest_policy`. A setting declared in the configuration is restored to its declared value, and one that is left out is cleared.

If the company wants Terraform to be where these settings are changed, the developer can ask an organization owner to turn on Claude Tag read-only mode. It stops most changes from outside Terraform and doesn't block the provider, so the pipeline continues to apply as before.